**`s3:GetObjectVersion` and `s3:ListBucketVersions` for EFS files**

`s3:GetObjectVersion` and `s3:ListBucketVersions` let users read a file's earlier versions in a customer-owned Amazon S3 bucket for Enterprise Frontier Safeguards (EFS), which is in beta. Add them to your users' IAM policies on top of the permissions for reading Transcripts and Safety Cases. Apply the same limits as that read access: `transcripts/`, `review-cases/`, `review-responses/`, `review-summaries/`, and `review-notices/`.